`CMA_SANDBOX_WORKSPACE_KEEP` and `CMA_SANDBOX_MAX_IDLE` are the two `.env` variables that control idle time in self-hosted Claude Managed Agents on Docker Compose. `CMA_SANDBOX_WORKSPACE_KEEP` sets how long an idle session keeps its `/workspace` volume, and it takes days or hours, such as `30d` or `12h`. `CMA_SANDBOX_MAX_IDLE` sets how long a sandbox keeps running after a turn, and its default is 1 minute.

```
CMA_SANDBOX_WORKSPACE_KEEP=30d
```